**Language Identification (LID) in Zoom RTMS transcripts**

Language Identification (LID) is the Zoom RTMS feature that auto-detects and auto-switches transcript languages. The troubleshooting guide in the Zoom Plugin for Claude names it as the cause of a noticeable startup delay before transcription stabilizes. When a fixed language is wanted, the fix is to set the spoken language with `src_language` and disable LID with `enable_lid: false`. This example fixes the language to English:

```javascript
transcript: {
  content_type: 5,
  src_language: 9,   // English
  enable_lid: false  // Fixed language, no auto-switch
}
```